Liam's marketing plugin is a folder with a manifest and several nested skill directories. He wants to upload an update and is unsure how folder structure survives an HTTP request.

Create Plugin Version in the Claude Enterprise Plugins API takes the same `multipart/form-data` format used when creating a Plugin, and it offers two ways to send the files. The first is one part per file, where each part's filename is that file's path inside the Plugin:

```bash
-F 'files[]=@plugin.json;filename=.claude-plugin/plugin.json' \
-F 'files[]=@SKILL.md;filename=skills/review-pr/SKILL.md'
```

The second is a single `.zip` or `.plugin` archive that holds all the files:

```bash
-F 'files[]=@plugin.zip'
```

With many nested files, Liam finds the archive simpler. Either way the request goes to `POST /v1/organizations/plugins/{plugin_id}/versions`.